An `agent.thinking` preview in Claude Managed Agents event deltas (beta) consists of one event. The stream sends `event_start` to signal that a thinking block has started, and it sends no `event_delta` events afterward, so there is no incremental text to accumulate. The preview concludes with the buffered `agent.thinking` event. That event serves as a progress signal and has no thinking content in it.